**Zoom sent my webhook an event called `endpoint.url_validation`. What am I supposed to send back?**

That event is Zoom's URL validation challenge. According to the Realtime Media Streams (RTMS) quickstart in the Zoom plugin for Claude, your server takes `payload.plainToken`, computes an HMAC-SHA256 of it keyed with the webhook secret token (`ZOOM_SECRET_TOKEN`), and encodes the digest as hex. It then returns JSON with two fields: the original `plainToken`, and the digest as `encryptedToken`. With Node's `crypto` module imported, the code is:

```javascript
if (event === 'endpoint.url_validation') {
  const hash = crypto
    .createHmac('sha256', process.env.ZOOM_SECRET_TOKEN)
    .update(payload.plainToken)
    .digest('hex');
  return res.json({ plainToken: payload.plainToken, encryptedToken: hash });
}
```